Zero data retention (ZDR) is an alternative that a platform serving Claude can give an eligible end customer in place of Enterprise Frontier Safeguards (EFS). The mark on the customer's user profile, which identifies them as eligible, is the same for both programs. ZDR still comes with terms of its own and a workspace of its own. Where the platform's customers apply directly to Anthropic, a different process applies, in which end customers apply for ZDR themselves.